**Claude 4.5 is the dividing line for the context window stop reason**

Claude 4.5 and later models can tell a Messages API caller, through `stop_reason: "model_context_window_exceeded"`, that output ended at the context window limit, and no opt-in is needed. A handler for that value that runs against an earlier Claude model depends on an extra step, because the stop reason must be enabled for those models. The opt-in is a beta header, `model-context-window-exceeded-2025-08-26`.